**`date` on Get Plugin Usage**

`date` is an optional query parameter of the Claude API endpoint `GET /v1/organizations/analytics/plugins`. It names the day for which plugin install and invocation usage is returned. The value is a UTC date written as YYYY-MM-DD, and the earliest day it accepts is 2026-01-01.

```
GET /v1/organizations/analytics/plugins?date=2026-02-10
```